Hannah handles marketing for a chain of ski rental shops. She wants to set up ongoing tracking work through Claude, halt it in the off-season, start it again later and read the results along the way.

Campaign management is one of the areas that the Local Falcon plugin's Claude marketplace listing says its tools cover. Five listed tools are named for actions on a campaign:

```
createLocalFalconCampaign
runLocalFalconCampaign
pauseLocalFalconCampaign
resumeLocalFalconCampaign
reactivateLocalFalconCampaign
```

Two more concern campaign reports:

```
listLocalFalconCampaignReports
getLocalFalconCampaignReport
```

For Hannah's seasonal pattern, the create and run tools match the start of winter and the pause tool matches the spring. Local Falcon lists resume and reactivate as two separate tools. The report pair follows a list-and-get pattern, with the plural "Reports" on the list tool and the singular "Report" on the get tool.